Customers buy an AI support agent because they want 24/7 coverage, so any gap counts as a product failure and rate limit errors are critical, according to software engineer Clara Park. Her company, Delight.ai, routes each Claude request by looking at real-time latency, error rates, and capacity. An internal proxy makes that choice per request between two routes treated as peers, the direct Anthropic API and Amazon Bedrock.